Marta manages product at a company that sells software for property managers. She has a folder of sample tenant messages and wants to know whether an Anthropic model can draft useful replies before she commits a sprint to the feature. Her company already runs on AWS, and she asks whether her team can try Claude there.

They can. Anthropic's Claude models are available in Amazon Bedrock, a fully managed service offering foundation models from leading AI companies through a single API. In Amazon Bedrock, Marta's team can experiment with Claude models and evaluate them for their own use case, which here means running her sample tenant messages through Claude and judging the drafted replies. Amazon Bedrock is serverless, so this trial involves no infrastructure for the team to manage.